Replies from a lesson-plan generator for language tutors started ending mid-sentence last week. The cause was a cost experiment: the developer had halved the allowed reply length, expecting Claude to notice the smaller space and write more tightly.

That setting, `max_tokens` on the Claude API, caps a single response invisibly to the model. Claude does not see the number, so lowering it does not make the model economize. The turns that needed the room are discarded and still billed, which means the experiment paid for lesson plans that nobody can use.

The fix is to restore a cap with enough room and to lower effort instead. The effort parameter governs how much thinking, tool calling, and self-verification the model does, and the model can see it. Lower effort usually generates fewer tokens. It can give up accuracy depending on the task and model, so test it on real lesson requests.